**Reading three failed follow-up requests: a Claude API log walkthrough**

A travel-planning app calls the Claude API with the `web_search` server tool and an MCP tool. Its error log holds three entries that contain `was found without a corresponding ... block`, where `...` stands for text that varies. In all three, a server tool was still waiting to run, meaning that its `server_tool_use` or `mcp_tool_use` block had no result block, and the follow-up request kept it from running. The error text and the previous `stop_reason` reveal why. They are tested in a fixed order, and the first match wins.

**Entry 1.** The message ends with ``but no `web_search` tool was provided``. This is the first test: the tool has vanished from the request's definitions. An ending of `is not available after the last message` means the same thing. The app must resend the `tools` array it sent before, and for the MCP tool the same `mcp_servers` too. Because this test matched, the `stop_reason` is not consulted.

**Entry 2.** Neither ending appears, and the previous `stop_reason` was `tool_use`. The app had placed a line of text after its `tool_result` blocks. The corrected user message contains only `tool_result` blocks, one per client `tool_use` block.

**Entry 3.** Neither ending appears, and the previous `stop_reason` was `pause_turn`. The app had appended a user message reading "keep going". That message has to be deleted, so that the final item in the request is the paused response, sent with the `assistant` role.